# Troubleshooting `claude plugin uninstall` in Claude Code

`claude plugin uninstall <plugin> [options]`, also available as `remove` and `rm`, takes a plugin out of one scope. A scope names the settings file that the command writes to.

### The output starts with `Failed to uninstall plugin "formatter@my-marketplace":`

The command prints this line and exits `1` when the plugin isn't installed at the scope it targeted. `-s, --scope` accepts `user`, `project` or `local`, and it falls back to `user` when omitted. A plugin installed for a project therefore needs the flag:

```bash
claude plugin uninstall formatter@my-marketplace --scope project
```

Success reads `Successfully uninstalled plugin: formatter (scope: project)`. In a terminal the word `Successfully` is left out.

### The failure line goes on with `"formatter" was not uninstalled:` and a settings file

This is a different problem. Claude Code was unable to confirm that the scope's settings have stopped switching the plugin on. Nothing is removed: the plugin remains installed along with everything it saved. Scripts that pass `--json` see `failureCode: "settings_still_on"`. The check exists in Claude Code v2.1.282 or later.

### The uninstall succeeded, but the message lists things that stayed

After removing a plugin from a scope, Claude Code reads back its list of installed plugins. When that read fails, the plugin might still be installed at another scope, so Claude Code leaves its stored options, its secrets and its data directory, `~/.claude/plugins/data/<id>/`, in place. The uninstall itself still counts as successful. The message names what was left and explains how to delete it. In `--json` output this case is marked `savedKept: "install_records_unreadable"`, a field that requires Claude Code v2.1.282 or later.